**Queries that execute in your own warehouse or lakehouse**

BigQuery, Snowflake, Databricks, Amazon Redshift, Oracle and PostgreSQL are named by CARTO as examples of places where Claude's queries can execute. The common point is that each one is a data warehouse or lakehouse the customer has connected. According to CARTO's listing in the Claude marketplace, that connected system is where a query runs when Claude makes it through the CARTO MCP (Model Context Protocol) Server.